During a load test, a site reliability engineer at a ticketing company sees CPU climb when requests arrive stuffed with huge or numerous headers. The service decodes and parses everything first and only then decides that the request is junk.

The order is the problem. SEP-2243, the Model Context Protocol (MCP) proposal that mirrors JSON-RPC fields into HTTP headers for the Streamable HTTP transport (created 2026-02-04, Final), says deployments SHOULD reject requests with oversized or excessive headers early in the pipeline. Early means before performing Base64 decoding, which MCP uses for header values that cannot travel as plain ASCII, and before parsing the body. The aim is to mitigate denial-of-service risks from crafted payloads. She moves the header size and count check to the front of the request path. Since SEP-2243 is a historical record, she confirms the rule against the current MCP specification.